A museum's developer divided the questions for a Claude-powered exhibit guide into three groups before tuning began and left the third group unscored. Seven versions later, he considers running that reserved group against every version to draw a nice trend line.

This setup is the optional three-way split in eval hill-climbing, the Claude Platform method of repeatedly running a fixed eval and changing the app between runs. The reserved group is the held-back test slice, and it is run once the loop has ended. Exactly two versions get scored on it: the baseline and the winner. The intermediate versions are left out. The difference between those two scores is the test-score delta that heads the final report. If that delta sits within noise of zero, the report says so plainly and recommends not merging.